The Developer API key is one of two kinds of API key on Claude Platform. It calls Claude, while the other kind, the Admin API key, manages an organization. A Developer API key is a secret: you create it in the Claude Console and send it with every request. It fits tools that require a key and servers that have no identity provider available. Some authentication methods for the Claude API use no key at all, so a key is not always needed.